An isolated virtual machine for every session, network egress switched off by default for Claude Enterprise, and connector credentials held outside the sandbox are the three measures Anthropic describes for Claude's agentic work. They apply to the cloud sessions of the unified Claude experience, in which chat and Cowork operate as one Claude.